`.addTool(...)` on the `AgentCreateParams` builder attaches the agent toolset to a Claude Managed Agents (beta) agent in the Java SDK. Its argument is a built `BetaManagedAgentsAgentToolset20260401Params`. That toolset builder accepts `.defaultConfig(...)` for default settings and `.addConfig(...)` for the settings of an individual tool. The `auto` permission policy used as the default here needs Java SDK 2.63.0 or later.

```java
AgentCreateParams.builder()
    .name("Coding Assistant")
    .model(BetaManagedAgentsModel.of("claude-opus-5-6"))
    .system("You are a helpful coding assistant.")
    .addTool(BetaManagedAgentsAgentToolset20260401Params.builder()
        .defaultConfig(BetaManagedAgentsAgentToolsetDefaultConfigParams.builder()
            .permissionPolicy(BetaManagedAgentsAutoPolicy.builder().build())
            .build())
        .addConfig(BetaManagedAgentsWebFetchToolConfigParams.builder().enabled(false).build())
        .addConfig(BetaManagedAgentsWebSearchToolConfigParams.builder().enabled(false).build())
        .build())
    .build();
```